**Redacting what a Code Mode script outputs in Claude Code**

To redact the output of a script in Code Mode, where Claude Code runs scripts that make tool calls, use a PostToolUse hook with `updatedToolOutput`. A UserPromptSubmit hook is the wrong choice for the job, even a managed one: on November 19, 2026, version 2.1.328 changed Code Mode so that hooks of that kind no longer ran on scripts' output.